**Looking up models in the Claude API**

A developer who wants to see which models are available, or who wants to fetch a single one, has an endpoint for each job in the Claude API beta reference. For the list of available models, the request is a GET to `/v1/models`, named List Models. For one particular model, its ID is appended to the path, giving `GET /v1/models/{model_id}`, named Get a Model.